Halfway through writing a cron job that checks for new agent work and creates pods, a developer on an insurance-quoting product wonders whether someone has already built this. The company runs its own Kubernetes cluster, which is neither Google's nor Amazon's.

Anthropic has built it for Claude Managed Agents (beta). It publishes a Helm chart named `cma-sandboxes`, together with the chart's images, and the chart runs one self-hosted sandbox per session on your own cluster. A component called the dispatcher does the cron job's work: it polls the environment's work queue and gives every session a pod of its own.

The chart isn't tied to a cloud vendor. It runs on Google Kubernetes Engine (GKE), on Amazon EKS, and on other clusters, provided the cluster meets the chart's prerequisites, such as nodes that run gVisor.